**Zoom RTMS: SDK or Manual WebSocket**

A backend that consumes Zoom RTMS, Zoom's stream of meeting, webinar or Video SDK session media, must get through a lifecycle of webhook, signaling handshake, media handshake, heartbeats and shutdown. The RTMS lifecycle flow document in the partner-built Zoom plugin (anthropics/knowledge-work-plugins repository) points to two ways of doing this.

**The SDK route.** According to that document, the RTMS SDK handles the whole lifecycle automatically. Its error-handling example, taken from the Arlo sample, still covers one case in application code: the SDK can be in an invalid state when `client.join(payload)` is called. The call is wrapped in try/catch, and an error whose message includes 'Invalid status' leads to a retry through `handleRTMSStarted`, the start-event handler, after 2000 ms:

```javascript
try {
  client.join(payload);
} catch (error) {
  if (error.message?.includes('Invalid status')) {
    console.warn('SDK in invalid state, waiting to retry...');
    
    setTimeout(() => {
      handleRTMSStarted(payload);
    }, 2000);
  }
}
```

**The manual WebSocket route.** Here the backend implements the flow in full, sending numbered messages on a signaling socket, which carries control messages, and a media socket, which carries the data. One control message is optional: to end a stream cleanly from its own side, the backend sends `STREAM_CLOSE_REQ` on the signaling socket.

```javascript
signalingWs.send(JSON.stringify({
  msg_type: 21, // STREAM_CLOSE_REQ
  rtms_stream_id: streamId
}));
```

After that request, the backend should expect a `STREAM_CLOSE_RESP` and then normal socket teardown.